The Claude for Financial Advisors plugin from Anthropic consists of skills written as plain instructions, in Markdown and JSON. No client data is stored in the plugin. At the moment an advisor runs a skill, Claude pulls the information it needs from whichever third-party systems are connected. If a system isn't connected, the skill falls back to material that the advisor pastes in or uploads.